**Rebuilding current posture by replaying events**

*Chatty question, sorry! I like event sourcing, so I thought I'd replay every Security posture activity from the Compliance API Activity Feed and derive today's state. Would that be accurate?*

Replay alone is not reliable, because a missing activity does not mean nothing changed. Changes made before the feed began recording these activities for your organization are not in it, nor are changes made while the Compliance API was off. The feed never adds activities for those later. Rarely, a change of any kind can also go unrecorded.

Get current results from the Security posture results endpoint instead. When you join the two, allow for unmatched rows: that endpoint can omit a control that an activity names.